**Q: Does Anthropic normalize issuer URLs when it checks a federated token? Ours are equivalent URLs, but the token spells out the port and our registration leaves it off.**

It does not treat equivalent URLs as equal. In a Workload Identity Federation (WIF) exchange, the `iss` claim of your identity provider's JWT has to equal the `issuer_url` that you registered, byte for byte. Scheme, port and any trailing slash all count, and a single differing character fails verification with `401` `authentication_error`. Print the claim and compare it with the registered value:

```bash
jq -rR 'split(".")[1] | gsub("-";"+") | gsub("_";"/") | @base64d | fromjson | .iss' <<< "$JWT"
```

If the token includes the port, the registered `issuer_url` must include it too.